Priya leads a small studio that builds 3D applications in Unity. A client has asked whether live video sessions could sit inside one of those applications, and she wants to know which kinds of project usually combine the two before she drafts a proposal.

The partner-built Zoom plugin in Anthropic's knowledge-work-plugins GitHub repository covers this. The plugin helps Claude plan, build and debug Zoom integrations, and the Unity section of its video-sdk skill lists five high-level scenarios for using the Zoom Video SDK with Unity:

1. Interactive virtual events
2. Training simulators with live instructor
3. Support walkthrough spaces
4. Product demo theaters
5. Experimental mixed-reality collaboration

Priya can compare her client's request against these five to find the closest match. The list is in the file `partner-built/zoom-plugin/skills/video-sdk/unity/scenarios/high-level-scenarios.md`.